`ncr-writeup`, the nonconformance report skill in Anthropic's Claude for Manufacturing plugin, uses ERP shipment records to locate parts that have already shipped, and it notes a limit for one ERP. Infor M3 delivery lines carry no lot. They therefore give only candidate shipments, matched by part and date, and each candidate is treated as unverified until it is confirmed.